About twice the output you expect, thinking included, is the headroom to allow when asking Claude for JSON through structured outputs. If the JSON and the thinking together should take around 1,500 tokens, plan for about 3,000. Two things make the margin necessary. Tokens spent on thinking draw from the same limit, and thinking is enabled by default for many models. In addition, output that never appears in the response can use up part of the limit. The setting that holds this number is `max_tokens`.